Sonnet 5.5 became the model behind Claude Code's Sonnet alias on Microsoft Foundry and Google Cloud's Agent Platform in v2.1.332, while Mantle alone got Sonnet 5. Foundry users also saw Opus 5.5 when they chose the Opus alias and Sonnet 5.5 as their default model in that release. The aliases involved in these v2.1.332 changes were `sonnet`, `opus`, and `default`.